# Decision guide: what is optional in the MongoDB Atlas fraud-review cookbook agent

The Claude Cookbook fraud reviewer (published June 22, 2026) runs on Claude Managed Agents through the Python SDK's `client.beta` calls. When adapting it, sort its parts by whether they can be left out.

**Should the `metadata` argument stay?** It can go. `metadata={"anthropic_cookbook": "claude-cookbooks/cma-with-mongodb-atlas"}` does nothing beyond telling Anthropic which cookbook the agent came from. Without it the call reads:

```python
agent = client.beta.agents.create(
    name="MongoDB Atlas fraud reviewer", model=MODEL, system=SYSTEM, tools=TOOLS
)
```

**Is reranking needed?** No. Reranking reorders the precedents from hybrid search, and the host builds the reranker function only if `ENABLE_RERANK` is set and an `ai_client` is available. In any other case its value is `None`.

**Must the agent fill in every tool input?** Optional inputs have host-side fallbacks through `inp.get(...)`. A missing `k` means 5 precedents, a missing `confidence` means 0, missing `risk_factors` become an empty list, and a missing `escalated` is False.

**Can the agent skip the human?** The system prompt allows a direct `record_decision` only for mandate failures and clear-cut cases. It requires `escalate`, with a `recommended_decision` and brief reason, for structuring amounts ($4,900-$4,999), for amounts >= $50,000 that the agent would otherwise approve, for `suspicious_patterns` reported by `detect_fraud_ring`, and for medium confidence (~75-85). Any one condition is enough.

**Is the approval receipt dispensable?** Double-spend detection relies on it later. When an approved transaction has a `mandate_id`, the host hashes `checkout_mandate_jwt` with SHA-256 and passes the `mandate_id`, `agent_pk`, hash and "approve" to `store_mandate_receipt`, which stores the AP2 mandate receipt.